A school registrar has Claude complete a field-trip permission slip, a PDF without fillable fields. Some box positions were extracted from the document's structure and others were measured in pixels from a page image. Can both kinds of numbers sit side by side in the file that describes the fields?

They cannot. The Hybrid Approach in FORMS.md, the form guide of the pdf skill in Anthropic's anthropics/skills repository, combines structure extraction with visual estimation and requires a single coordinate system in fields.json. Every field, whichever way it was located, is expressed in PDF coordinates, so pixel measurements are converted first. The page entry uses `pdf_width` and `pdf_height`, the keys that signal PDF coordinates:

```json
"pages": [
  {"page_number": 1, "pdf_width": 612, "pdf_height": 792}
]
```